**Q: I maintain a Zoom App that has been live for a while, and I worry that an SDK call will vanish one morning. How does Zoom retire APIs, and how should I prepare?**

According to the migration guide in the Zoom plugin's zoom-apps-sdk skill, Zoom typically deprecates Zoom Apps SDK APIs gradually, in three stages. First, the API is marked deprecated in the docs. Next, newer clients begin returning it in `unsupportedApis`, the list on the object that `zoomSdk.config()` returns. Finally, the API stops working in future client versions. The guide's best practice is to check `getSupportedJsApis()` at startup and implement fallbacks:

```javascript
const { supportedApis } = await zoomSdk.getSupportedJsApis();
```

Test `supportedApis` for each API you depend on, and take another path when one is missing.